Before agents in a self-hosted Claude Managed Agents deployment start relying on a new Keycloak realm, two sets of checks have to run: the Keycloak administrator's and the deployment operator's. One of the operator's checks adds a scope and looks for an error. With Keycloak, the error to look for is `invalid_scope`, and the scope to add is `roles`. That check is the operator's scope test, and the whole set is known as the tests for accepting grants, meaning the workload authorization grants that the deployment signs.